**My agent seemed to "call" a tool, but nothing executed. The call is just sitting in the reply text. Claude Opus 5, `"thinking": {"type": "disabled"}`. Is my parser broken?**

The likely cause is the thinking setting. When thinking is off, Claude Opus 5 can write a tool call into its text, and it can also include `<thinking>` and other internal tags there. A call written as text never runs. It also remains in the conversation history, so later turns still carry it.

The fix on the Claude API is to replace `disabled` with adaptive thinking and pick a lower effort level, for example:

```json
{
  "thinking": {"type": "adaptive"},
  "output_config": {"effort": "low"}
}
```

Leaving out `thinking` altogether also gives you adaptive thinking.